`cargo add anthropic schemars serde --features anthropic/schemars,serde/derive` installs everything that typed structured outputs need in the Claude Rust SDK. Typed structured outputs return Claude's schema-following JSON as a deserialized Rust value. The command adds three crates and turns on two features: `schemars` on the `anthropic` crate and `derive` on `serde`. Afterward, a struct can derive `Deserialize` and `JsonSchema` and be named in `client.messages().parse::<T>()`.

```bash
cargo add anthropic schemars serde --features anthropic/schemars,serde/derive
```